**Q: I assumed Zoom whiteboards are reached through the same MCP URL as meetings. Is that right?**

No. Zoom hosts Whiteboard MCP as its own Model Context Protocol (MCP) surface, with URLs under `/mcp/whiteboard/` rather than the `/mcp/zoom/` path of the Zoom MCP server. It offers two transports:

| Transport | URL |
|---|---|
| Streamable HTTP (recommended) | `https://mcp-us.zoom.us/mcp/whiteboard/streamable` |
| SSE (fallback) | `https://mcp-us.zoom.us/mcp/whiteboard/sse` |

Streamable HTTP is the recommended choice, and SSE is the fallback. The Zoom plugin for Claude, a partner-built plugin in the anthropics/knowledge-work-plugins repository, keeps the same separation in its skills: Whiteboard MCP is covered by a dedicated whiteboard skill.